Responsibility can be split between two companies when you use Claude through Google Cloud. In one arrangement, access and billing sit with Google Cloud, your Google Cloud project is the way in, and Anthropic operates the Claude API that answers the requests. That arrangement is called Claude Models on Google Cloud (Anthropic managed). Google Cloud has two Claude offerings in total, and this division of work describes the Anthropic managed one.